`/ship` in Claude Code has Claude work on reviewers' comments during a watch, its ongoing checking and fixing of the pull request. On bitbucket.org and Azure DevOps there is a caveat: Claude can skip teammates' comments. If the repository is private, you can allow those comments.